Confirming that only Anthropic assumes the IAM roles created for your Amazon S3 bucket takes one region and one account number. The account to expect on all `AssumeRole` calls into those roles is the one in your setup file, `804820989669` if the file came from the Claude Console. The region is `us-east-2`, regardless of the bucket's own location. For Enterprise Frontier Safeguards (beta) on Claude Platform, the place to look is **Event history** in AWS CloudTrail.